**Q: I read that on self-hosted runners with `--nested-model-access` and server-managed settings, an older Claude Code gets refused, and updating it solves that. Is that the current state?**

That described one release only. Claude Code 2.1.347 (December 14, 2026) made a breaking change to self-hosted runner sessions with `--nested-model-access` and server-managed settings: an older Claude Code started inside such a session was refused, and the remedy was to update it or turn the option off.

One day later, version 2.1.348 (December 15, 2026) made another breaking change, so that `--nested-model-access` works as it did in 2.1.346. That means no nested model access under server-managed settings or under Anthropic-managed git. The update-or-disable advice therefore belongs to 2.1.347.